List cost is the quantity that a session budget measures in Claude Managed Agents (beta). To compute it, the platform prices everything that the session consumes at public list rates and keeps a running total. That total is compared with the budget's `max_list_cost`, whose `amount` is given in US cents, so `"500"` stands for $5. The session stops issuing new model requests once its list cost reaches that figure.